Seeing `Please run /login` or `Failed to authenticate` while using Google Cloud's Agent Platform on a Claude Code version older than v2.1.273 can mean Agent Platform returned a 401 for expired or rejected credentials. Following that generic prompt won't renew Google Cloud credentials; with application default credentials, `gcloud auth application-default login` is one way to renew them. From v2.1.273, Claude Code labels the same 401 as `Google Cloud credentials expired or invalid`.